# Decision Guide: Close the Case or Hand It Off?

At semester end, a clinic using the legal-clinic plugin from Anthropic's claude-for-legal repository sorts each active case by whether it continues or ends. The `/semester-handoff` skill counts either outcome, closure or transition to a new student, as a consequential action. Both pass through the supervision workflow set in the `## Supervision style` section of the clinic's `CLAUDE.md`, backed by the Part 0 role check that confirms a licensed supervising attorney owns the setup.

**Is the case continuing into the next cohort?**
If so, it belongs in a handoff memo. Handoff exists for cases that move from one cohort to the next.

**Is the incoming student known?**
If the professor has chosen someone, the skill records that name. Otherwise the case is marked "TBD — professor to assign". The skill never picks the student, since assignment is the professor's job.

**Is the case ending at semester end?**
Then `/semester-handoff` is not the tool that closes it. The case should get a final internal status memo for the file:

```
/legal-clinic:status internal
```

The status skill writes for three audiences, `client | internal | court`, and the closing memo uses the internal one. The case should also be marked closed in the handoff document.

**Can the case be marked closed right away?**
No. The professor must sign off on the case-closing memo first. This holds under all three supervision styles, which are formal review queue, configurable flags and lighter-touch. Even under lighter-touch, where ordinary memos carry only the standard AI-assisted label, closing memos route to the professor before closure.